**I've already got our MCP servers defined in a `.mcp.json` file. I assume I can paste those entries straight into Claude Code's `managedMcpServers` and they'll all load?**

The format carries over, but not necessarily every entry. Claude Code's `managedMcpServers` managed setting, which lets an organization provide MCP servers to every user, takes the same entry shape as `.mcp.json`, so you don't need to learn a new layout. The catch is that any entry naming a command to run is skipped. The setting provides HTTP or SSE servers. If your `.mcp.json` holds a mix, the HTTP and SSE entries fit the managed setting, while the ones that name a command won't reach your users through `managedMcpServers`. Go through the file before copying and note which entries name a command.